**External apps you signed in to with Claude** is the list on claude.ai where users unlink apps. It sits under **Settings > Account**. In Sign in with Claude, a beta service, unlinking ends the sign-in connection, which is the record of a lasting link between an app and the user's Claude account. The user can take this step personally, without going through the app's developer. An unlink can't be undone: linking again requires the user to sign in and approve offline access, which creates a new connection.